# How Claude Code v2.1.257 hardened background service startup

Agent view, the research-preview screen opened with `claude agents`, manages Claude Code sessions that keep running with no terminal attached. Opening or dispatching such a session can involve starting the background service. Version 2.1.257 addressed three ways in which that step failed.

The first affected npm installations on macOS. While npm replaces the Claude Code binary during a self-update, it lays down a placeholder. Earlier versions ran the placeholder, and the start failed with `Error: claude native binary not installed.` during the install window. The release changed the start to wait for the install.

The second concerned a download in progress. When someone opened or dispatched a background session while another Claude Code process was downloading an npm update, earlier versions waited ten seconds and then failed with `Couldn't start the background service`, although the download was still running. Version 2.1.257 lengthened the wait to as much as two minutes while the install runs. The wait still ends in failure if it runs out, and the message then reads `Claude Code is being updated by npm on this machine`.

The third was specific to Windows. A stale lock file, `~/.claude/daemon.lock`, made every start fail with `exited before it became reachable` until the user deleted the file. The release taught Claude Code to replace the lock in either of two cases: the file was written before the machine last booted, or the process ID recorded in it now belongs to a different process.

| Platform | Error before v2.1.257 | Behavior introduced |
| - | - | - |
| macOS, npm | `Error: claude native binary not installed.` | Waits for the install |
| npm update downloading | `Couldn't start the background service` | Waits up to two minutes |
| Windows | `exited before it became reachable` | Replaces the stale lock |